`defer_loading: true` marks a tool as deferred on the Claude API, and it can appear in two places. A tool added by value under the `inline-tools-2026-09-15` beta, through a `tool_addition` block in a `role: "system"` message, may set it inside `definition`. A tool that is already known when the first request is sent belongs somewhere else: declare it in the `tools` array with `defer_loading: true`, then show it later by reference.